The "Documentation Pattern" is one of the common patterns in the plugin-dev plugin's command-development skill for Claude Code slash commands. It takes a source file as its argument and references it as `@$1`, combining the `@` file-reference syntax with the first positional argument. Claude is asked to produce comprehensive documentation covering five items.

```markdown
---
description: Generate documentation for file
argument-hint: [source-file]
---

Generate comprehensive documentation for @$1 including:

- Function/class descriptions
- Parameter documentation
- Return value descriptions
- Usage examples
- Edge cases and errors
```